An open-source maintainer dislikes digests that list the same pull request two days running, or that lose items when a morning is skipped. She asks where a briefing agent could keep track of what it has already covered.

In the daily-brief quickstart of the `anthropics/claude-quickstarts` repository, a Claude Managed Agents scheduled deployment, that tracking lives in a state memory store. The file `agents/daily-brief/deployment.md` attaches it under `resources`:

```yaml
  - path: ./memory_store_state.yaml
    access: read_write
    instructions: Your state. Bookmarks, ledger, notes, proposals, and run records.
```

Access is `read_write`, so the agent can both read and update the store. It holds bookmarks, a ledger, notes, proposals and run records. According to the quickstart's README, each source has a bookmark, so a late or skipped run loses nothing, and the ledger stops the agent repeating yesterday's items.